The three connector gates in Claude Enterprise are the organization gate, the role gate and the member gate. They stand between any connector (Claude's access to another application, such as a drive or wiki) and a member actually using it. The organization gate decides whether the connector is available at all, the role gate decides whether a group's role includes it, and the member gate depends on the member connecting their own account. Claude can access the connector's data only when all three are open.